Ingrid works on a frontend in VS Code while a second Claude Code session handles the backend. The backend session sometimes sends a message across, and it is held until she decides what to do with it. She wants to decide from the panel and to know if she missed one.

Claude Code 2.1.333 (November 30, 2026) added three buttons in VS Code for held messages from other sessions: Deny, Deliver and Always deliver. Ingrid presses Deliver to let a message through, Deny to refuse it, or Always deliver for the standing choice.

A held message can expire if nobody answers it. In the same release, Claude Code gained a notice for when a held message from another session expires unanswered, so Ingrid learns about one that lapsed while she was away.